# Decision guide: choosing a `settingSources` value in the TypeScript Agent SDK

The `settingSources` option of `query()` lists which settings files the SDK reads from disk. Its entries have the type `SettingSource`:

| Value | File | Purpose |
| :- | :- | :- |
| `'user'` | `~/.claude/settings.json` | Global user settings |
| `'project'` | `.claude/settings.json` | Shared project settings under version control |
| `'local'` | `.claude/settings.local.json` | Local project settings, gitignored when Claude Code saves a setting to the file |

**You want the same filesystem settings as the Claude Code CLI.** Omit the option or leave it `undefined`. All three sources load.

**You want none of the three files.** Pass an empty array:

```typescript
import { query } from "@anthropic-ai/claude-agent-sdk";

const result = query({
  prompt: "Analyze this code",
  options: { settingSources: [] }
});
```

**You want only some of them.** Name the ones to keep. This call reads `.claude/settings.json` and skips user and local settings:

```typescript
const result = query({
  prompt: "Run CI checks",
  options: { settingSources: ["project"] }
});
```

**You need CLAUDE.md project instructions.** Make sure `"project"` is in the list, because loading those instructions depends on it.

One limit holds for every choice: certain inputs are outside the control of `settingSources` and are read whatever value it has, including the empty array.